A junior developer at a laundry-pickup startup is told to start linking the company's Google Cloud bucket to Claude and doesn't know who clicks what. This is customer-owned storage in Enterprise Frontier Safeguards (EFS, in beta), and the person who connects the bucket is an Organization Admin in the Claude Console.

The admin first checks which Anthropic organization is open. It has to be the one whose workspaces will use the bucket. Then:

1. Open the Data retention page at platform.claude.com/data-controls/retention.
2. Select **Organization** at the top.
3. Click **Connect storage**.

Three symptoms call for help from Anthropic: **Connect storage** is absent, it is there but unavailable, or **Google Cloud Storage** is labeled **Not available yet**. In any of those cases the admin contacts the company's Anthropic account team.